Kenji, a technical writer at a logistics company, is comparing several published examples of instruction files for Claude Code. Before he reads them all, he wants to know whether the write-ups share a format or whether each author arranged things differently.

In the GitHub repository anthropics/claude-code-playground, they share one. Each entry in the `claude-code/claude-md/` directory, which holds real `CLAUDE.md` files used by people on the team, follows the repository's template at `_template/README.md`. Kenji can read that template first and then go through the folders, one per file.

The same rule covers the whole `claude-code/` directory. Every entry there, including those under `hooks/`, `settings/`, `workflows/` and `mods/`, follows `_template/README.md` and also the pre-flight checklist at `_template/PREFLIGHT.md`.